**If I add `--no-session-persistence` to Claude Code, nothing from the session touches my disk, right?**

Not quite. The flag skips writing the session's transcript to disk, but some session files are still saved even when you use it. Don't treat it as a guarantee of zero writes.

Two other points matter. The flag works only in print mode, the non-interactive mode you get with `-p`. And with no transcript written, you can't resume that session afterward, so use it for runs you don't expect to return to:

```bash
claude -p --no-session-persistence "query"
```